**Q: Half of my `design_project_created` events have no `source_project_id`. Missing data?**

Probably not; look at `creation_method` on those events. In the Compliance API activity feed (`GET /v1/compliance/activities`), `source_project_id` is an optional field on the `design_project_created` activity. It names the existing project that a new Claude Design project was created from, which applies when the project came from a duplicate, a remix, or template-from-project. For direct creation, the field is unset.

An event with `creation_method` of "direct" will therefore have no source project. For "duplicate", "remix", and "template_from_project", read `source_project_id` for the original and `design_project_id` for the newly created project.